For turning a bank statement, a card statement or a brokerage statement into a spreadsheet, the Claude marketplace lists a plugin whose description promises that conversion along with a check that each one adds up. That plugin is called Basic Money. The claim about checking comes from the plugin's own listing, which appears at claude.com/marketplace/plugins/basic-money.